Beyond its required `name`, a service account in the public beta Anthropic Terraform provider can be adjusted in three ways: with a free-text note, an org-level role, and a switch for whether Terraform refuses to destroy or replace it. The free text goes in the String argument `description`, the role in `organization_role`, and the switch in `deletion_protection`. All three are optional arguments of `anthropic_service_account`.